# Design note: a documentation assistant on Amazon Bedrock

**Goal.** The assistant answers product questions from our user guide and shows which article supports each answer. It uses Claude's search results feature, in which retrieved text is sent as `search_result` content blocks that include a source and a title.

**API choice.** We deploy on Amazon Bedrock, where search results are available through the Messages API for all models. Managed Agents is not listed for search results there. The same holds for Amazon Bedrock (bedrock-runtime), Claude Models on Google Cloud (Google managed) and Microsoft Foundry, so a Messages API design remains supported if we move to any of them.

**Block placement.** The Messages API accepts the blocks in a tool result or directly in a user message. Our retrieval step finishes before we call Claude, so we use the user message. Its content array pairs the results with the question:

```json
[
  {
    "type": "search_result",
    "source": "https://docs.company.com/guide",
    "title": "User Guide",
    "content": [{ "type": "text", "text": "Important documentation..." }],
    "citations": { "enabled": true }
  },
  { "type": "text", "text": "What does the guide cover?" }
]
```

If Claude later needs to search during a conversation, a custom tool can return the same blocks in its tool result.

**Data handling, for reference.** The search results feature is eligible for zero data retention (ZDR), and restrictions apply to Covered Models. It is eligible for HIPAA readiness as well. The endpoint named for both statuses is `/v1/messages` with a `search_results` source.